Switching a Claude API request from Claude Opus 5.6, Claude Sonnet 5.6, or Claude Haiku 5.5 to `claude-fable-5-2` changes the effort level if the request never set one. Those three models fall back to `medium`, while the new target falls back to `high`. Effort guides how much the model thinks, and thinking can't be switched off on Claude Fable 5.2, whose adaptive thinking is always on.